**Matching each web option to the right managed agent tool**

The search tool and the fetch tool of a Claude Managed Agents agent took different extra settings after the August 19, 2026 update. A user location went on the `web_search` entry as `user_location`. A content token maximum went on the `web_fetch` entry as `max_content_tokens`. Both entries lived in the `agent_toolset_20260401` `configs` array, whose entries became per-tool types for developers working in the typed SDKs.